# Decision guide: cloud task, Desktop task, or `/loop` in Claude Code

Claude Code has three ways to schedule recurring or one-off work, and all three allow a custom schedule. The questions below separate them.

**Must the work run while your computer is off?** Choose a cloud scheduled task. It runs in the cloud, on Anthropic-managed infrastructure by default, and needs neither a running machine nor an open session. Cloud tasks persist across restarts. The trade-offs are that they start from a fresh clone with no access to your local files, and they cannot run more often than once an hour. MCP access comes from connectors configured for each task, and permission prompts default to Auto mode.

**Does the work need local files and tools, with no session open?** Choose a Desktop scheduled task. It executes on your machine, which must be on, and it survives restarts. MCP servers come from config files and connectors, and permission prompts are configurable per task. The shortest interval is 1 minute when Claude sets the schedule and 1 hour when you use the forms.

**Are you in a session and want quick polling?** Choose `/loop`, the bundled skill that repeats a prompt. It needs both the machine on and the session open. A loop reads local files, takes its MCP servers and permission prompts from the session, and can fire as often as once a minute. After a restart it is restored on `--resume`, with some exceptions.

| Need | Choice |
| :- | :- |
| Reliable runs without your machine | Cloud |
| Local files and tools, no open session | Desktop |
| Fast polling during a session | `/loop` |